**Who Handles What: Agents and the Operations Team**

Anthropic's guide "The AI Investment Firm" describes a division of labor for middle-office operations. Agents investigate breaks (items that fail to match in reconciliation) and watch shared inboxes, while the operations team directs their work. The guide considers this work a fit for agents because there is a lot of it, it follows rules, and teams measure it already. The situations below show where each kind of item goes under that arrangement.

**A request arrives in a shared mailbox.** The agent that the operations team has watching its mailboxes sorts the request and routes it.

**The request is routine and internal.** The agent answers it, drawing on systems of record.

**The request is close to its deadline.** The agent escalates it to the operations team.

**A broker or administrator statement needs checking.** Claude compares the statement against the firm's internal numbers. Each discrepancy it finds is cited by page.

**A break needs judgment.** The operations team works through it.

These assignments add up to the outcome the guide gives for operations. Routine work, with inbox triage and statement checks as the named examples, is handled by agents. The breaks that call for judgment are worked by the people on the operations team, who also remain the ones directing the agents.